**Groups need `read:rbac_groups` in the Claude Enterprise Admin API, so I assume I need that scope to read custom roles too?**

That assumption doesn't carry over. The scope for custom-role reads in a Claude Enterprise organization is `read:members`, the same one that member and invite `GET` endpoints use. An Enterprise Admin API key that has it can call all three role endpoints:

- `GET /v1/organizations/rbac_roles` to list roles
- `GET /v1/organizations/rbac_roles/{rbac_role_id}` to get one role
- `GET /v1/organizations/rbac_roles/{rbac_role_id}/permissions` to list what a role grants

An organization-level key works for these calls, and the results describe your own organization's roles. A key with the read-only `read:org_audit` scope can make these `GET` requests as well. The `read:rbac_groups` scope is the one that group `GET` endpoints require.